At a regional insurer, three departments have each started talking about AI, and each has a different idea of what it is for. The chief operating officer has been asked to get things moving and wonders what should come before any project starts.

Anthropic's Enterprise AI Transformation Guide calls this opening stage "Lay the foundation." It is the first of the three steps in Anthropic's approach to enterprise AI transformation. Organizations begin by building a solid AI foundation, and the guide names three things that foundation includes: strategy development, stakeholder alignment, and governance.

For the chief operating officer, that means working out the company's AI strategy, bringing the three departments and other stakeholders into agreement, and setting up governance. The two later steps, "Launch a pilot" and "Scale impact," follow once this base is built.